### The archived tunnel's tokens are still live?

*I believed archiving our compromised Claude Enterprise MCP tunnel invalidated everything attached to it. The engineer says the tokens need separate work.*

The engineer is correct: archiving doesn't revoke tokens. As Owner, do this:

1. On the **Tunnels** page, set **Status** to **All**.
2. Open the archived tunnel.
3. Revoke each token under **Setup tokens**.
4. Revoke each token under **Connect tokens**.

If any revoke fails, let the engineer know. One kind of tunnel skips token revocation altogether: a tunnel whose banner said "This is a beta tunnel."